**I've been answering POSTs with 307 out of habit, and our site has a strict Content Security Policy. Anything to change for the form that links Sign in with Claude to a logged-in account?**

Two things. First, redirect from that form with status 302 or 303. A 307 sends the form's contents on, so it's the wrong status here.

Second, look for a `form-action` directive in your Content Security Policy. If the policy has one, add `https://auth.claude.com` to it. Both points apply when a logged-in user adds Claude as a way to log in, a flow that starts from a `POST` form. Sign in with Claude is a beta service.